**Four mistakes to rule out before launching EFS for your Amazon Bedrock customers**

Suppose your company serves Claude to other businesses (end customers) on Amazon Bedrock and is preparing to become an Enterprise Frontier Safeguards (EFS) platform. Each of these errors is easier to prevent than to repair.

**1. Linking the wrong Anthropic organization.** During the application, the Verification Portal has you sign in, link your AWS account and apply to be a platform, then accept the EFS terms for customer use. The organization to sign in to is the one that will hold your user profiles, which identify end customers to Anthropic. A link made in the portal is one you can't remove yourself.

**2. Picking an AWS account with settings you want to keep.** Platform setup turns off EFS and Enterprise Data Controls for the account, and zero data retention could end along with them. Stay away from any account that has zero data retention or that has EFS for your own traffic.

**3. Enabling EFS too broadly.** EFS should be on only for the Bedrock projects of eligible end customers, one project per customer, with a separate eligibility attestation from you for each. Switching it on across the account or the AWS Organization undoes that isolation, and requests that name no linked project can start failing with a 400 error.

**4. Overlooking the health data rule.** EFS must not be used for traffic that includes protected health information (PHI). That holds even when you have a Business Associate Agreement (BAA) with your cloud provider. A BAA with Anthropic has a different effect: EFS is not currently available for your organization on Amazon Bedrock.